**Questions on what a TLS-terminating proxy holds in Anthropic Sandbox Runtime**

With `network.tlsTerminate`, Anthropic Sandbox Runtime (srt) decrypts tunnels in its own process, so it holds connections, data and certificates on behalf of sandboxed clients.

*How long does an idle tunnel keep its slot?*
A tunnel past its handshake is idle when it has no request on it and nothing queued for its client. It is closed 10 s after its ClientHello if a whole request head has not come, and 6 s after a response if no request follows. Responses advertise `Keep-Alive: timeout=5`, so the close comes 1 s later than that.

*Does a slow server cause a timeout?*
Not once the request is all in. A whole request may wait for its response without limit.

*What ends a stuck transfer?*
A tunnel is closed 300 to 360 s after the last movement if its request is incomplete, is held back for an upstream that takes no more, or its client does not take what is queued.

*Is a slow reader treated as stuck?*
A client that keeps reading, slowly or in bursts, loses nothing. The exception is one taking under about 5 KB/s of a response larger than the kernel's buffers hold, which counts as stopped.

*How much response data is queued?*
On Node and Bun alike, a response to a client that is not reading waits at about 1 MiB for that client, or at 256 MiB over all tunnels together.

*Are uploads bounded as well?*
Under Node, the runtime holds back a body that the upstream is not reading. Under Bun, it is buffered in the SRT process without bound.

*How many certificates are kept?*
The proxy keeps the leaf certificates of the 256 most recently used host names, and leaf certificates share a single key per certificate authority.